Scholar Sidekick's six tools differ in how much input they take. The Claude marketplace plugin's resolve, format and export tools (`resolveIdentifier`, `formatCitation`, `exportCitation`) accept either a single identifier or a batch, with the identifiers separated by commas or newlines. Its three checks, `checkRetraction`, `checkOpenAccess` and `verifyCitation`, are single-citation checks and handle one citation at a time.